An identity provider, for Claude Platform OAuth (beta), is infrastructure that your company operates. Anthropic is never the identity provider. The service signs short-lived JWTs for your back end, and it publishes its public keys in the form of a JSON Web Key Set (JWKS). When one of those JWTs is sent as a client assertion to authenticate your OAuth app, its `iss` claim is the identity provider's issuer. This meaning of the term applies only to Claude Platform OAuth.